An A/B test for a used-car valuation agent sends half its traffic to Claude Opus 4.5 and half to Claude Opus 4.6, both on Claude Platform on AWS. The tester worries that the flag that lets one model reason between tool calls will break requests to the other, and starts writing a branch to strip it.

The branch is unnecessary. The flag is the `interleaved-thinking-2025-05-14` beta for extended thinking (the deprecated thinking type `"enabled"`). Five platforms accept it on any model and ignore it where it does nothing: the Claude API, Amazon Bedrock (`bedrock-mantle`), Claude Platform on AWS, Claude Models on Google Cloud (Anthropic managed), and Claude Models on Google Cloud (Google managed).

Accepted doesn't mean effective. Claude Opus 4.5 interleaves with the beta, while Claude Opus 4.6 ignores it and needs adaptive thinking to reason between tool calls.